**Q: What exactly do I lose if a Claude API conversation hops to a different model at turn 12?**

Two things are at stake. The first is the prompt cache, which starts over on the new model, so the earlier turns are read as uncached input, and every uncached input token adds to time to first token. The second is reasoning: for many pairs of Claude models, the thinking that the first model produced is dropped at the switch. That second loss depends on the pair, so it does not hit every combination.

If turn 12 is simply harder or easier than the turns before it, keep the same model and change effort, which sets how many tokens the model spends. The per-message form of effort does this between user turns and keeps the cached prefix.